**Our team moved to Claude Platform on AWS. I figured I'd reuse my bearer-token curl against api.anthropic.com to list models. Same thing?**

The AWS request looks different. On Claude Platform on AWS, the List Models call goes to a regional AWS host, is signed with AWS SigV4 using your AWS credentials, and names the workspace in the `anthropic-workspace-id` header:

```bash
curl https://aws-external-anthropic.$AWS_REGION.api.aws/v1/models \
    -H 'anthropic-version: 2026-10-21' \
    --aws-sigv4 "aws:amz:$AWS_REGION:aws-external-anthropic" \
    --user "$AWS_ACCESS_KEY_ID:$AWS_SECRET_ACCESS_KEY" \
    -H "x-amz-security-token: $AWS_SESSION_TOKEN" \
    -H "anthropic-workspace-id: $ANTHROPIC_AWS_WORKSPACE_ID"
```

`$AWS_REGION` appears in both the hostname and the signing string. The access key ID and secret go in `--user`, and the session token goes in `x-amz-security-token`.